**The 60-second window for an MCP server to begin responding**

Sixty seconds is how long Claude Code waits, by default, for certain Model Context Protocol (MCP) servers to begin answering each request. The window applies to HTTP servers, SSE servers, and claude.ai connector servers. A server that needs longer before it starts responding can be accommodated in either of two places, each taking a millisecond value greater than `60000`: the `timeout` field in the server's configuration entry, or the `MCP_TIMEOUT` environment variable.